The month-end-prep skill in Anthropic's small-business plugin sets a gate after it flags transactions that need attention in the ledger. It tells Claude to present the count, as in "14 transactions need attention," and to list those transactions so that the user can resolve them in the ledger. Claude is told not to advance with items still open unless the user explicitly says "skip for now."